**Model routing in Claude Code dynamic workflows**

Model routing in a Claude Code dynamic workflow starts from a default: every agent runs on the session's model. The JavaScript orchestration script that Claude writes can depart from that default and send a stage to a different model. A typical split assigns mechanical extraction to a cheaper model and reserves the strongest model for the hard judgment calls. Users steer the routing from their prompt. One exception is the `CLAUDE_CODE_SUBAGENT_MODEL` environment variable, which overrides the model of all agents at once.